**Revoking Claude Tag credentials while keeping history**

To take a set of credentials away from Claude in Slack without losing session transcripts, routines, or memory, delete the Claude Tag bundle that contains them. The credentials are revoked in every place the bundle applied, although a session already running may hold one briefly until the change reaches it. A channel rule that had no other bundle also loses its environment. The command is **Delete bundle**, in the menu on the bundle's page. Owners and Claude Tag admins can use it, except on a bundle named by a channel rule, which takes an Owner.